**Q: Hi all, bit puzzled. We used the offline installer for Claude Desktop on 3P, yet I still see requests to `downloads.claude.ai`. Did the install go wrong, and will the app break if those requests fail?**

That traffic doesn't point to a bad install. Claude Desktop on third-party (3P) requests the Claude Code model catalog, which is signed picker metadata, from `downloads.claude.ai`, and devices installed with the offline installer request it too.

The app doesn't need the catalog to run. What chats, tasks, and Code sessions do need in order to start are the VM workspace bundle and the Claude CLI binary, and the offline installer variant includes both in its package. Devices that use the standard installer still need the host, because they download those two components from it.